**Keeping the option of a spend cap open**

Not sure yet whether an agent run needs a dollar limit? In Claude Managed Agents (beta), starting with a cap leaves more choices than starting without one. A capped session can have its limit changed or dropped whenever you like, while a session that began uncapped answers with a 400 error if you try to add one later. The safe step is to include `budget` when creating the session.